**Switching my agent to Haiku to speed it up. Smallest model = fastest, right?**

Not automatically, once you measure a task end to end. In the Claude latency optimization cookbook's test (November 2, 2026), Haiku 5.5 at medium and high effort was the slowest model. Its median (p50) task times were 7.0–9.7s and its p90 times were 22.8–33.1s, while Sonnet 5.5 finished at a p50 of 3.5–5.4s. The cookbook noted that smaller models wrote faster but sometimes wrote more.

Haiku 5.5 did win on cost: it was the cheapest, at about $0.002–$0.003 per task. These numbers come from one 154-task agent eval, and latency varies with service conditions, so time your own tasks before switching.